**Q: Effort is just low, medium and high, isn't it? And do I use it instead of adaptive thinking or alongside it? (Java)**

**A:** There are five levels, and you use it alongside. `OutputConfig.Effort` in the Claude API Java SDK defines `LOW`, `MEDIUM`, `HIGH`, `XHIGH` and `MAX`. Combining one of them with adaptive thinking, the mode recommended for Claude 4.6+ models in which Claude decides when and how much to think, gives you cost-quality control.

```java
MessageCreateParams params = MessageCreateParams.builder()
    .model("claude-opus-5-6")
    .maxTokens(16000L)
    .thinking(ThinkingConfigAdaptive.builder().build())
    .outputConfig(OutputConfig.builder()
        .effort(OutputConfig.Effort.LOW)
        .build())
    .addUserMessage("Summarize this paragraph in one line.")
    .build();
```

The two settings take separate builder calls: thinking goes through `.thinking(...)`, and effort goes through `.outputConfig(...)`, since `MessageCreateParams.Builder` has no `.effort()` method of its own.